**I only use Claude Code plugins, I don't write them. I've got one API token that I use for both my dev and production setups, and I figure that's fine?**

That goes against the advice in the plugin-dev toolkit's MCP authentication reference, which tells plugin users to use different tokens for dev and prod. It is one of six best practices aimed at users rather than developers. The others are to set environment variables before using the plugin, keep tokens secure and private, rotate tokens regularly, keep `.env` files out of git commits, and review OAuth scopes before authorizing. Scopes are the permissions determined by the MCP server, and you see them during the OAuth consent flow.